**How to write a spend limit from TypeScript**

Someone who wants to put a spend limit on an organization with the Anthropic TypeScript SDK might look for `create` or `update`, but neither exists on the beta `spendLimits` resource. Writing a limit means a POST request to `/v1/organizations/spend_limits`, answered with a `BetaSpendLimit` object, and the method that makes this request is named `set`.

```ts
// client: the SDK client; params: the request parameters
client.beta.organization.spendLimits.set({ ...params })
```